Why did the backup model never run? A developer of a travel-planning assistant sees a reply from Claude that politely says it won't help with a request, and expects the Claude API fallback setup to have passed that request to another model.

Two different things can look like a "no". A classifier refusal happens when a safety classifier, a check on requests and responses, declines: the response has `stop_reason` set to `refusal`, with no answer or only part of one, and `stop_details` explains it. Fallback, sending the same request to another model, is for that case. The travel reply is the other kind, an answer that declines in ordinary text, and such an answer doesn't trigger fallback. Nothing is misconfigured. When investigating a missing retry, check `stop_reason` first to learn whether a classifier refusal occurred at all.